**Q: Not getting any Smart Embed events in Zoom Contact Center. My hunch is the postMessage listener's filtering. Right place to look?**

A: Yes. The Contact Center web troubleshooting guide in the Zoom plugin, a partner-built Claude plugin in Anthropic's knowledge-work-plugins repository, says Smart Embed events are not received when the postMessage listener's origin/type filtering is missing or incorrect. That filtering is the listener's check on where a message came from and what type it is. Absent filtering counts as a cause, just as wrong filtering does. The guide's fix has two parts: implement strict message handling, and respond to the required init and search events. After correcting the origin and type checks, confirm that your handler also answers those events.